Each September, a university research computing group onboards new graduate students to Claude Code. The lab administrator's checklist asks everyone to change how the tool seeks approval at the start of each terminal session, and half of them forget.

She can move that choice into Claude Code managed settings, which are delivered from the Claude admin console, an MDM system, or a file on disk, and which take precedence over local configuration. The key `permissions.defaultMode` selects the permission mode that developers' terminal sessions start in, replacing the built-in starting mode. If the group also wants auto mode unavailable, `permissions.disableAutoMode` removes it.

The starting mode described here applies to terminal sessions. The VS Code extension has its own conditions for when it reads a `defaultMode` that an administrator sets, so she checks those separately for students who work in the editor.